`shareApp()`, `sendAppInvitation()` and `openUrl({ url })` are Zoom Apps SDK methods that reach beyond the app's own panel. As described by the zoom-apps-sdk skill in the partner-built Zoom plugin (anthropics/knowledge-work-plugins), `shareApp()` shares the app screen with participants, `sendAppInvitation()` invites users to open the app, and `openUrl({ url })` opens the given URL in an external browser. They are part of `@zoom/appssdk`, the SDK for web apps running inside the Zoom client.